**Got the lite `report.html` out of `/claude-api build-eval`. I assumed lite meant scores only, so there's nothing to audit?**

You can still audit it. In the lite report, every per-case row links to that case's trace file, which records the exchange that was graded. Open two or three traces, read them, and ask whether you would have given the same grade.

Artifacts need separate handling. If your cases involve input PDFs or images, generated HTML, SVG or plots, or files the model wrote, their paths have to be named in the handover message that accompanies the report. Whoever sends you the lite report should list them before asking you to sign off on the grading method.